**Isn't Claude's Microsoft 365 integration read-only? I thought it could only search mail and files.**

It can do more than read once write tools are enabled. Write tools are an optional part of the Microsoft 365 connector that let Claude act on a member's behalf. With them, Claude can:

- send email and manage drafts
- manage calendar events
- update mailbox settings
- create and update files in OneDrive and SharePoint
- send messages in Microsoft Teams

They take additional setup: a Microsoft Entra administrator consents to the updated permission set, and the write tools are enabled for the Claude organization. Turning them on or leaving them off has no effect on the read and search tools, which work the same either way.